# Sizing `dispatcher.retentionDays` with a short calculation

In self-hosted Claude Managed Agents on Kubernetes, the sandbox chart's defaults give every session a 10 GiB volume for `/workspace`. The volume remains when the session's pod is gone, which lets the next message find the files. The dispatcher, the component that assigns sandbox pods to sessions, usually removes a volume within about 5 minutes of an archive (done after the turn ends) or of an error that ends the session, and usually within 20 minutes of a deletion. For sessions that nobody archives, there is `dispatcher.retentionDays`, whose default of `0` means off.

The value must be larger than two durations added together:

* the longest time a session waits for a message
* your longest outage

Suppose users return after at most 9 days and the worst outage lasted 2. The sum is 11, so 14 leaves room. The 7 idle days in the Amazon EKS example values file would be too few here.

```yaml
# cma-values.yaml
dispatcher:
  retentionDays: 14
```

A number that's too low costs files: the session's next sandbox has none of them in `/workspace`, aside from new clones of its repositories.

The count isn't reset when you apply the value. A sandbox that has been stopped for 20 days is already past 14, and deletion can begin within about 5 minutes.

Nor is day 14 a deadline, because the dispatcher can keep a volume longer. Archive a session whose files must go. No volume is freed while the dispatcher can't reach the server or has its environment key refused, and under a `Retain` reclaim policy, the disk and files survive every deletion, an uninstall included.